After cloning a teammate's repository, Noor started Claude Code and was asked whether to allow a tool connection that came with the project. She declined without reading it, and now she needs that tool. Oddly, the team's nightly `claude -p` script uses it without ever asking.

Both behaviors are expected. The connection is a project-scoped MCP server, defined in the repository's `.mcp.json`. For security reasons, Claude Code prompts for approval in interactive sessions before using such servers. To clear her earlier choices, Noor runs:

```bash
claude mcp reset-project-choices
```

The nightly script differs because some sessions can't show the prompt. In these, Claude Code loads project-scoped servers without asking:

- `claude -p` runs
- Agent SDK sessions
- cloud sessions outside a project's threads

Listing a server in `disabledMcpjsonServers` is one way to keep it out of those sessions.